A seed catalog's agent, running on `claude-sonnet-5-5`, calls the company's supplier lookup, which returns links to growing guides. The session uses async tools, and the developer wonders when those links become fetchable.

In Claude Managed Agents (beta), `web_fetch` opens only URLs that have appeared in the session through accepted sources. The lookup is a custom tool, one your application runs. With async tools, Claude calls custom tools from scripts and not directly, so a URL in the result can count only after two steps:

1. Claude reads that the script has ended.
2. Claude writes the whole URL in a message or a later script.

The URL can then count, unless the tool's result is marked `is_error: true`. This holds even when the tool merely repeats input that a script built, so keep `allowed_domains` on `web_fetch` set to the suppliers' sites.